# Multi-Agent Architectures

A multi-agent architecture, as described in Anthropic's guide "Building Effective AI Agents," coordinates several specialized agents on complex problems that exceed what a single generalist system can do. No single AI model handles everything. A task is decomposed, distributed and executed across agents, which often have distinct expertise for particular types of query, and their results are then synthesized into one coherent response.

## Why add agents

The guide supports the approach with a measurement and an argument. The measurement comes from internal Anthropic research, which showed multi-agent systems outperforming single-agent systems by 90.2%. That figure carries a condition: it applies to complex tasks that require pursuing multiple independent directions simultaneously. The argument is that intelligence reaches a threshold at which "multi-agent systems become a vital way to scale performance," because "groups of agents can accomplish far more" than individuals. The guide likens this to human organizations.

## How the agents are arranged

All the agents work toward common goals, but the structure can vary. An orchestrator, meaning a coordinating agent, might delegate work to specialists. Alternatively, the system might be a hierarchy in which senior agents manage subagents.

## How they communicate

Two channels are named in the guide. Agents can communicate directly with one another, or they can coordinate through shared memory and message queues.

## How they specialize

Agent Skills are modular packages of specialized knowledge, workflows and tool integrations. According to the guide, they can be distributed strategically across the agents in a system to create deep specialization.